**Q: Rivet env vars in the Zoom plugin for Claude: the client ID and secret are the only ones I always need, correct?**

Correct. The Rivet SDK environment variable reference in the partner-built Zoom plugin marks only `RIVET_CLIENT_ID` and `RIVET_CLIENT_SECRET` as always required. They hold the OAuth or product client ID and client secret that a Rivet module uses. Every other key is optional or tied to a particular setup, such as receiver flows, Server-to-Server OAuth, User OAuth or a multi-module app.

To get the two values, open the Zoom App Marketplace, select your app, and go to Basic Information, which shows the Client ID and the Client Secret.

```env
RIVET_CLIENT_ID="..."
RIVET_CLIENT_SECRET="..."
```